# Decision guide: is this repository a safe place for a /ship or /steward watch?

A watch is Claude's ongoing work on your pull request from a Claude Code session, started by `/ship` after its review or by `/steward`. It runs on your computer with your credentials. Answer these questions before you leave one alone.

**Do you trust everyone who can merge to the base branch or push to your branch?** Claude can merge the base branch into yours, including scripts that run by themselves, and it's instructed to merge in what other people push to your branch. If the answer is no, don't run a watch there. One exception exists: when Claude Code sees that such a merge would change its settings, `.mcp.json`, or git's config files, Claude leaves the merge to you.

**Do you know what your branch's programs do?** Claude runs them, tests included. Claude Code's check covers the starting command, under the session's permission mode, and nothing further. A program could merge or force-push as you.

**What do your Claude Code hooks run?** They run without asking, and the file they run may be one that Claude has edited.

**Who can write the steward instructions?** When your checkout has `.claude/skills/steward/SKILL.md`, Claude follows it. Anyone who can merge to the repository can write that file.

**Whose comments will Claude act on?** A comment can lead Claude to run commands and push, so add only reviewers and bots that you trust, as in `/steward +my-lint-bot`. Don't count filtering by author as a security boundary. On Bitbucket and Azure DevOps, default and required reviewers can have their comments acted on even when they have no push access.